Builders who want a Claude API product to charge usage to a customer's Claude Platform organization need an OAuth app, which they create in the Claude Console. They also add `billing_policy` to each request that the customer pays for. Anthropic gives these as the starting steps for linked billing, a feature available in beta as of November 17, 2026.